Before a planning meeting, the head of engineering at an event ticketing company wants a short agenda. The company has a staff tool for drafting venue briefs and a fan-facing help bot, both built on Claude, and Anthropic has just approved its application. She would rather settle the open questions now than midway through a form.

For Enterprise Frontier Safeguards (EFS, in beta) on Claude Platform, three decisions come before setup:

- **Whether to accept the terms.** EFS and Enterprise Data Controls need them.
- **How each organization is used.** The answer is internal use or customer use, given by real use and by the definitions in the EFS setup guide.
- **Which organizations to link or create.** An organization can't use EFS until it's linked.

Deciding early matters because the company can't itself undo linking an organization, selecting **Customer use**, or accepting the terms.